**Streaming input and the Agent SDK's turn and spend caps**

Streaming input, in which one Claude Agent SDK session receives a series of user messages, keeps the session alive after a cap result. The two caps then behave differently. The count for `maxTurns` / `max_turns` starts over. The total for `maxBudgetUsd` / `max_budget_usd` accumulates across messages, so once spend reaches the cap, later messages in the same conversation end with the same `error_max_budget_usd` result. A `/clear` starts the budget over. In TypeScript, the loop also throws if the last response ends in an error result.